**I dropped one Claude model tier, it passed my eval, and costs fell. Am I finished?**

Not necessarily. In an eval-driven cost search over Claude model tiers and effort levels, a pass makes that configuration the incumbent (the cheapest passing option so far) and sends you down another tier. You probe the next tier further down as long as a configuration there is projected to cost less than the incumbent. Teams do skip this. In a measured migration on an ordinary-workload eval, the actual program found a lower tier that passed at low effort and never asked whether the tier beneath it would pass too. Replaying that migration under the walk's rules raises exactly that question as the next probe.